# Appearance versus behavior in Claude Code 2.1.326

Claude Code's 2.1.326 release contains both interface improvements and changes to what the tool does. Comparing two of each shows which ones deserve attention after an upgrade.

| Area | Kind | What 2.1.326 does |
|---|---|---|
| Dialog messages and toggles | Interface | Errors, warnings and confirmations in many dialogs begin with ✘, ⚠ or ✔. On/off settings read `on` / `off` in `/config`, `/memory` and auto mode setup. |
| `/autocompact`, `/scroll-speed` | Interface | A slider displays every value, accepts Home and End, accepts clicks in fullscreen, and fits narrow terminals. |
| Starting mode | Behavior | Terminal and VS Code sessions with no mode set start in auto mode, not Manual mode, when the organization's policy hasn't loaded. |
| Hook decisions | Behavior | A hook's `"decision": "block"` holds in more cases. |

The interface rows alter how information is shown and how a value is picked. A user sees the same three symbols across many dialogs and the same `on` / `off` wording in three places.

The behavior rows can change results without any action from the user. Someone who has never set a mode may find a session in auto mode while policy is still unloaded. Someone whose hook (a check run around tool calls) prints a block decision on every run may see calls start to be blocked, since that decision now takes effect in situations where it did not before.